A corporate development manager is checking a profile of an acquisition target. She finds notes on the target's customers and suppliers but nothing saved from its earnings call, and she suspects that something failed.

Nothing necessarily did. The tear-sheet skill in the S&P Global plugin (anthropics/financial-services) defines two structured-text intermediate files in `/tmp/tear-sheet/`, and they serve different audiences.

`earnings.txt` holds the quarter, date, key quotes, guidance and key drivers. It is used for Equity Research, IB/M&A and Sales/BD tear sheets.

`relationships.txt` holds customers, suppliers, partners and competitors, each with descriptors. It is used for IB/M&A, Corp Dev and Sales/BD tear sheets.

Her Corp Dev run therefore calls for `relationships.txt` and not `earnings.txt`. An Equity Research run is the reverse, while IB/M&A and Sales/BD runs use both files.